**Which tools does Anthropic run for me?**

*Q: List of the main Anthropic-hosted tools in the Claude API, and what each does?*

A: On Claude Platform these are called server tools: you declare them, and Anthropic executes them on its infrastructure. The main three are:

- **Web search** looks things up on the internet and returns results that carry citations.
- **Code execution** has Claude write Python and run it inside a sandbox.
- **Web fetch** pulls in the full content of URLs.

Choose by the job. A question about a recent event calls for web search, computing the mean and standard deviation of a list of numbers calls for code execution, and reading the whole of a page whose address you already have calls for web fetch.